The manager of an internal platform team sized her company's engineering systems around how much code people can write in a week. With AI agents now producing changes too, she asks whether other leaders expect such systems to hold up.

Uber's Chief Technology Officer, Praveen Neppalli Naga, does not expect that at Uber. On Office Hours with Boris Cherny, the claude.com series in which Cherny talks with technical leaders, he said: "We spent the last 10 years building infrastructure based on human volume. It’s not going to scale for the volume of agent diffs that’s going to follow." A diff is a set of code changes, so agent diffs are changes produced by AI agents. His statement is a forecast about Uber's own infrastructure, at a company that, according to the episode, ships 65,000 diffs a week.